**Following one change through a Claude API latency report**

Imagine a measured latency search, a staged comparison of many changes on an eval, in which an effort setting different from the current one ends up in a chosen result for a Claude API workload. Suppose it is a trade: faster, at the price of a little quality. It surfaces in three places.

**1. Among the results.** Effort is swept together with model and thinking, and each combination of those three is a configuration. The results part displays every configuration, so the ones using the new effort setting stand beside those that lost. The author may present this as a plot or as a table.

**2. In the options table.** The setting has its own row with status "kept". Since it is a trade, the Note column has to spell out what it gives up, here the quality lost. The same cell names the route that measured the change, which it would do for a lever with no downside as well.

**3. On its diff.** The edit handed to the user carries a tag. This change ran against the eval during the sweep, so it is *measured*.

Now take a second change that has a status but has not yet met the eval. Its diff is tagged *quality not checked*, whether the status is kept, dropped or can't tell, and it moves to *measured* only after the eval has run on it. The search provides for that: in the passes that remove each kept change once, every change that hasn't yet met the eval is added once.